"The screen goes blank, then a paragraph pops in," reads a bug report for a wedding seating planner. The app streams responses from Claude Sonnet 5.6 through the Claude API with `display: "summarized"`, which returns a condensed account of Claude's reasoning. The developer suspects that her server is buffering the stream.

Her server is probably fine, because the report matches the expected sequence. On Claude Sonnet 5.6 and Claude Opus 5.6, a stream with `display: "summarized"` first has a stretch without text while Claude reasons. The summary then comes through in `thinking_delta` events, the stream events that carry a thinking block's text.

Only the summary is held back. Everything else in the response streams in the normal way, and that includes progress updates. She should design the interface for the quiet stretch, for example with a waiting state that gives way to the summary when text appears.